**Steps from "five graded outputs in memory" to something my lead can open?** Using `/claude-api build-eval`.

Write the cases to disk in the shape the full eval runner uses, then build the report. Each pilot case becomes a row in `results.jsonl` and gets one trace file holding its exchange, all under the flow's `baseline/` directory:

```
.claude/hillclimb/<flow>/baseline/results.jsonl
.claude/hillclimb/<flow>/baseline/traces/<id>_rep0.json
```

Here `<flow>` is the name of the flow being evaluated and `<id>` identifies the case. Next, run the workflow's report builder on the flow directory, `.claude/hillclimb/<flow>/`, one level above `baseline/`. It produces `report.html`, which is what your lead opens to review the grading before approving it.